`client.beta.sessions.events.stream` is used as a `with` block in the Python SDK to receive the events of a Claude Managed Agents (beta) session. The user message is sent inside the block, after the stream has opened. The loop then reads events as they arrive and branches on `event.type`.

```python
with client.beta.sessions.events.stream(session.id) as stream:
    client.beta.sessions.events.send(
        session.id,
        events=[{"type": "user.message", "content": [{"type": "text", "text": "Write a hello world script"}]}],
    )
    for event in stream:
        match event.type:
            case "session.status_idle":
                break
```